**A second Claude call grades my outputs against a rubric. Do its tokens need logging somewhere, or only the app's?**

Log both. On each `results.jsonl` row of a `/claude-api build-eval` eval, the app's call is described by `model` and `usage`, and the grading call by `judge_model` and `judge_usage`. Cost is then derived like this:

```
cost_usd = model × usage + judge_model × judge_usage
```

The second term applies only when the judge fields are present on the row. Omit them in a model-graded eval and the judge's spend drops out of the total, which can make up to half of the real cost invisible. Your runner only records these fields; the dollar figure is worked out later, by the full viewer or at reporting time.